**Q: Hi! I'm scripting setup for our conference rooms on Zoom Phone. Each Zoom Room gets a number and a calling plan, and later we may take them away again. What scopes cover that?**

Four OAuth scope names are involved, per the granular scopes reference in the Zoom plugin, a partner-built Claude plugin in Anthropic's knowledge-work-plugins repository. Assigning phone numbers to a Zoom Room uses `phone:write:room_phone_number`, and removing a number uses `phone:delete:room_phone_number`. Assigning calling plans uses `phone:write:room_calling_plan`, and removing a plan uses `phone:delete:room_calling_plan`. The reference lists each only with an `:admin` or `:master` suffix. The `:admin` set is:

```
phone:write:room_phone_number:admin
phone:delete:room_phone_number:admin
phone:write:room_calling_plan:admin
phone:delete:room_calling_plan:admin
```

The other listed forms end in `:master` in place of `:admin`.